# Two similar Claude Tag errors about a different organization

"This workspace is connected to a different Claude organization" and "Already connected to a different organization" are separate Claude Tag errors. The first is about an individual: a person selects **Connect Claude account** from Slack and signs in with an account from an organization the workspace isn't paired with. The second belongs to setup: the console rejects a workspace pairing code pasted on the setup page because that Slack workspace is already paired with another Claude organization.